**When sec-default learns a plugin's id**

Claude Code's sec-default mod hears a plugin's id at the plugin's admission. It uses that id at `tool.register` to let an organization's own plugin keep its name where the engine leaves it in the `user` tier, among a person's plugins. The timing matters after a load that seats the mod afresh while other plugins stay seated, which a policy change mid-session can cause. After such a load, the organization's own plugin is refused its name until the session restarts.